At a mid-sized furniture retailer, Tobias leads the front-end team. Every release follows the same pattern: features get built, then someone spends days checking by hand whether the pages work for disabled shoppers, and the fixes arrive late. He would prefer that checking to happen while the code is being written.

Deque's Axe Accessibility plugin, listed in the Claude marketplace, is pitched at this problem. In the listing's words, "your agent builds, tests, and remediates accessibility in the loop, so it's never a separate, manual chore." To remediate means to fix the problems found. The claim is that the coding agent handles all three activities, building, testing and fixing, as part of its ordinary work. The listing says the plugin currently does this through the Axe MCP Server's scan, remediate and verify workflow, with guided tests available on request.